The escape notification draft of the `ncr-writeup` skill, in Anthropic's Claude for Manufacturing plugin, addresses a customer whom nonconforming parts have reached. It contains five things:

- the part, revision, quantity shipped and shipments involved
- the nonconformance in plain terms, against the cited requirement
- what the customer is asked to do, usually to quarantine the receipt and confirm whether any have been installed or shipped on
- what the plant is doing about it and when the customer will hear next
- the reference of the nonconformance report (NCR)